Theater stage managers use a Python tool to plan set changes with Claude Opus 5.6. The plan merits careful work, while the one-line recap for the crew's call sheet is routine. Per-message effort (beta) lowers the effort level for the recap: an empty `system` message goes between the last `assistant` turn and the new `user` turn, and the top-level value stays `high` so the cached prefix still matches.

```python
client = anthropic.Anthropic()

response = client.beta.messages.create(
    model="claude-opus-5-6",
    max_tokens=4096,
    output_config={"effort": "high"},
    messages=[
        {"role": "user", "content": "Plan the Act 2 set change in three steps."},
        {"role": "assistant", "content": "1. Strike the sofa. 2. Fly in the backdrop. 3. Reset props."},
        {"role": "system", "content": [], "output_config": {"effort": "low"}},
        {"role": "user", "content": "Recap that in one sentence."},
    ],
    betas=["mid-conversation-output-config-2026-07-01"],
)
```

Because the message follows an `assistant` turn, `low` begins at the next `user` turn, which is the recap request.